Version one of a campground directory's update agent works: on `claude-opus-5-6`, it hands each state park to a copy of itself and merges the results. Now the developer asks what the next improvement should be.

With Claude Managed Agents (beta), the step after a roster (the coordinator's delegation list) containing only `{"type": "self"}` is a separate worker agent on a smaller current-generation model. Claude Haiku 5.5 is the usual choice, and Claude Sonnet 5.6 fits when the worker needs more judgment. The worker is created with its own `client.beta.agents.create` call, for example with `model="claude-haiku-5-5"`, a narrow `system` prompt and only the tools it needs. It is then listed beside `self`, not in place of it. In the coordinator's `multiagent` block, using the Python SDK:

```python
"subagents": {"type": "enabled", "predefined_agents": [worker.id, {"type": "self"}]},
```

The worker's tokens are billed at its own model's rates.